**Q: What has to be covered in the consent form, per the clinical-trial-protocol skill, and which rules does it point to?**

Citing 21 CFR 50.25, Anthropic's clinical-trial-protocol skill lists these key elements of informed consent: the research purpose, duration, procedures, experimental nature, risks and discomforts, benefits, alternatives, confidentiality, compensation (if applicable), voluntary participation, withdrawal rights, and contact information. On compliance, the skill points to 21 CFR Part 50, ICH-GCP E6(R2), the requirements of the IRB (institutional review board), and, for US studies, HIPAA Authorization. These appear under protocol Section 10.1, the Informed Consent Process, in the skill's Step 4 file in the anthropics/life-sciences repository.